**Handling additions to the Inference hooks protocol in Python**

New block kinds, product values, and app kinds may show up at the HTTPS service that returns allow or deny verdicts for a Claude Enterprise organization's Inference hooks. Novelty in a block's `type` or in `source.application` must never be the reason for rejecting a request. An unfamiliar block promises nothing beyond `type`, though its other fields are open to inspection. For app kinds, map anything unfamiliar in `source.client` to `null`:

```python
KNOWN_CLIENTS = {"mobile", "desktop", "web", "cli", "ide"}

def client_of(frame):
    client = frame["source"].get("client")
    return client if client in KNOWN_CLIENTS else None
```